Response streaming is a way to reduce perceived response time in a customer support chatbot built with Claude. The user receives the answer progressively, a piece at a time, and does not have to wait for the entire response to be generated before reading any of it. The technique is recommended when responses are potentially lengthy, where it can improve user engagement and satisfaction. The gain is in how long the wait feels to the person in the chat.